**Q: For Claude in Microsoft Foundry, does `model` always take the model ID? A teammate named ours `my-claude-deployment` and now I'm unsure.**

It takes the deployment name. A deployment is the model instance you call through the API, and its name defaults to the model ID, for example `claude-opus-5-6` for Claude Opus 5.6. The two match only until someone picks a custom name in the Foundry portal, which is useful for managing different configurations, versions or rate limits.

In Python your call would be:

```python
import os
from anthropic import AnthropicFoundry

client = AnthropicFoundry(
    api_key=os.environ.get("ANTHROPIC_FOUNDRY_API_KEY"),
    resource="example-resource",
)

message = client.messages.create(
    model="my-claude-deployment",
    max_tokens=1024,
    messages=[{"role": "user", "content": "Hello!"}],
)
```

Replace `example-resource` with your resource name. A deployment can't be renamed after creation.